Before implementing a call to a Zoom Rooms endpoint, a developer should look up its exact scopes on the matching operation page of the Zoom API Hub. The reason is that Zoom defines scope names operation by operation, and those names are often granular. This guidance comes from `rooms.md`, the Rooms API endpoint inventory in the rest-api skill of the partner-built Zoom plugin in the anthropics/knowledge-work-plugins repository.